**Allow for 30 days** is the choice to select when the Claude desktop app asks whether Claude can use your computer and you want Claude Science (beta) to run code there. Anyone who declined that request earlier can grant permission later by turning on **Allow Claude access to this computer** in **Settings > Desktop app**.